`global` is the Enterprise Frontier Safeguards (EFS, beta) region that covers Global endpoints for Claude models on Google Cloud (Google managed), and its bucket belongs in `us-east4`. A region here means a group of endpoints. The other two are `eu`, for EU multi-region with a bucket in `europe-west4`, and `us`, for US multi-region with a bucket in `us-west3`. Each region a platform uses needs a bucket of its own. Ask your Anthropic account team first if you want a regional endpoint.